**Q: What goes in the "Here's what you built" part of the launch-your-agent wrap-up?**

It holds two tables. In the `wrap-up` skill of anthropics/launch-your-agent, the first has one row for each Claude Managed Agents primitive that now exists, such as an agent, environment, session or deployment. Each row gives the primitive's emoji, what it is in one plain sentence, what it is set to, its live ID, and which card on the overview page shows it. Primitives deliberately not used get muted rows at the end that say "see NEXT-DIRECTIONS".

The second table is the run log, with columns for run, rubric version, verdict and a one-line note.